**Q: How does Cowork decide whether to use an integration, a browser, or my actual screen?**

Claude Cowork reaches for the most precise tool first, in a three-step order:

1. **Connectors.** If a direct integration such as Gmail, Google Drive, Microsoft 365, or Slack is available, Claude uses it.
2. **Browser.** Without a connector for the tool you need, Claude may work in the browser built into the Claude Desktop app, or in your own Chrome through Claude in Chrome if Chrome is your preferred browser.
3. **Screen interaction.** Last comes computer use, where Claude clicks, types, and navigates your desktop apps directly.

The third step requires computer use to be enabled; it's in beta for Pro, Max, and Ultra plans in Claude Desktop on macOS and Windows.